**Failing** appears in the Claude Console's **Delivery** column when the last delivery of spans to an OpenTelemetry destination failed. Hover over it to see the last error, such as "TLS failure" or "HTTP error (status 404)", then use that text to find the likely cause. The same gesture works on **Disabled**, the state of a destination that doesn't receive spans: hovering shows why. The column's state can be up to a minute late.